Retries are on by default in the Anthropic Ruby SDK, with a limit of two, which makes three attempts counting the original Claude API request. The failures that trigger them are connection errors, timeouts, 408 Request Timeout, 409 Conflict, 429 Too Many Requests and 5xx server errors. The status code doesn't always decide: when a response includes an `x-should-retry` header set to `true` or `false`, the SDK follows the header instead.